Checking a tunnel's certificate authorities (CAs) is the follow-up step after an Owner revokes a setup token, the token used to add CAs to a Claude Enterprise MCP (Model Context Protocol) tunnel. The occasion is a departure from the organization, which does not invalidate tokens that the person created or deployed. The other token type gets different treatment: a connect token that passed through their hands should be replaced.